`scope_id:` is the keyword on `client.beta.files.list` that points the listing at one Claude Managed Agents session in the Ruby SDK. Its value is the session ID, for example `"sesn_abc123"`. The call also passes `betas:`, an array containing the beta name `managed-agents-2026-04-01`. With both arguments in place, the result's `data` holds the files belonging to that session.

```ruby
files = client.beta.files.list(scope_id: "sesn_abc123", betas: ["managed-agents-2026-04-01"])
```